**Self-hosted sandboxes and deployments for Managed Agents in C#**

Self-hosted sandboxes for Claude Managed Agents were added to the Anthropic C# SDK in version 12.22.0, released on 2026-05-19, and the client shipped sandbox helpers with them. Managed Agents deployments followed in version 12.29.0 on 2026-06-09. That same 12.29.0 release also brought support for environment variable credentials in Managed Agents.